**Reusing a routine and bringing in outside context**

Each month, Oluwaseun, an accountant at a catering company, pastes the same long list of instructions from a text file to get a report prepared his way. He also copies in background from outside the workbook, because the open file tells only part of the story.

Claude for M365, the set of Claude-powered add-ins for Excel, PowerPoint, Word, and Outlook, supports Connectors and Skills for needs like these. Together they extend Claude with external context and reusable task recipes. Connectors address the first part, context from beyond the file or email that is open. Skills address the second, a recipe for a task that gets used again. For Oluwaseun, the monthly reporting routine is a candidate for a Skill in place of the text file, and the outside background points to a Connector.